Custom slash commands in Claude Code store repetitive prompts as markdown files in the `.claude/commands/` directory, and the file name becomes the command. A file named `performance-optimization.md` becomes available as `/performance-optimization` in any conversation. Commands accept arguments through `$ARGUMENTS` or numbered placeholders like `$1` and `$2`, which let users pass specific files or parameters. The sample command in Anthropic's CLAUDE.md guide (November 25, 2025) ends with this placeholder:

````markdown
**Code to review:**
```
$ARGUMENTS
```
````